Key attachment is an optional step in turning on Enterprise Frontier Safeguards (EFS, beta) for a workspace on Claude Models on Google Cloud (Anthropic managed). You select your customer-managed key under **Encryption key** in the Claude Console, and your data is then encrypted with your own key. Attaching is permanent. Go through the limitations of customer-managed keys beforehand, whether you're about to save an already created workspace or to create one with EFS selected.